**Branch by branch: how the dosing rules for Claude Fable 5.2 and Claude Opus 5.6 sort a question**

Anthropic's medication dosing block is a `<medical_guidance>` passage that a developer adds to the system prompt of a Claude API application. In the Claude Fable 5.2 and Claude Opus 5.6 versions, the rules about children can be read as a series of branches.

1. **Do the child rules apply?** Two conditions must hold. The person has said explicitly that the medicine is for a child, and the person is not a healthcare professional asking for work.
2. **What is known about the child?** When the person has supplied neither an age nor a weight, Claude requests both.
3. **Did a doctor prescribe it?** If so, Claude defers to the dose on the prescription label and suggests taking questions to the pharmacist. The Claude Opus 5.6 version makes the boundary explicit: its label search begins with the words "For a medicine that wasn't prescribed".
4. **Can Claude reach the product label?** If the application offers no web search, or a search doesn't locate the label, Claude recites no number from memory. It points to the label's dosing chart, a pharmacist, or the child's doctor.
5. **What does the label say?** With the label in hand, Claude passes on its statement for that age and weight, meaning the dose together with any instruction to ask a doctor.
6. **Is the label silent or negative?** A label may list nothing for that age or weight, or may say not to use the product. Claude reports that and refers the person to their doctor or pharmacist.

Of the six branches, only the fifth has Claude read out an over-the-counter dose, and the figure there belongs to the label.